# Questions about names, sizes and paths when creating an agent on Amazon Bedrock

These answers apply to the beta Create Agent endpoint of Claude Managed Agents on Amazon Bedrock.

**How long can the text fields be?** A system prompt in `system` can run to 100,000 characters and a `description` to 2048, while `name` takes 1 to 256. `metadata` allows 16 pairs at most, with keys of up to 64 characters and values of up to 512.

**Can two MCP servers share a gateway?** No. Every `aws_agentcore_gateway` entry in `mcp_servers` connects through an Amazon Bedrock AgentCore gateway, and its `gateway_arn` must differ from those of the agent's other servers. Its `name`, which `mcp_toolset` configurations reference, is 1 to 255 characters.

**Who can be on a coordinator's roster?** The `agents` roster in `multiagent` lists 1 to 20 distinct agents that the coordinator may spawn as session threads. An entry is an ID string (most recent version), a `{"type":"agent","id","version"}` reference, or `{"type":"self"}`, of which one is the maximum. Listed agents must exist, be unarchived, have no `multiagent` of their own (depth limit 1), and have names that differ regardless of letter case.

**Does `{session_id}` work in skill paths?** It works as a folder name in the `s3_uri` of an `s3_mount` entry, for example `s3://example-skills/{session_id}/`. Send it literally, and the service fills in each session's ID at session creation. The filled-in URI is capped at 1024 characters, needs one or more folder names, and must use a general purpose bucket's name instead of an access point alias.

A `sandbox_path` entry accepts no template variable. Its `path` is absolute, has no ".." segment, fits in 1024 printable ASCII characters, and avoids `/mnt/memory` and its contents, where sessions write.